A developer at a logistics firm has Claude writing small scripts that crunch shipment data, and she can't tell where to look to see whether a script ran or what it printed. With Programmatic Tool Calling (PTC) on the Claude API, Claude writes code that calls her tools inside the code execution environment, and the outcome comes back as its own content block, a Code Execution Result. That block shows the status and the script's stdout.

The Claude Cookbook's PTC example, published November 24, 2025, used `claude-sonnet-4-6` from Python (3.11 or higher, Anthropic Python SDK >= 0.72). Its result block read "Success (exit 0)", followed by this stdout:

```
Found 8 engineering team members

Employees who exceeded $5,000 standard budget: 3
ENG001: Alice Chen - $9177.88
ENG003: Carol White - $6483.49
ENG007: Grace Taylor - $5289.35
```

She should read the status line first, then the printed text.